**Q: A new check called "Claude Approvals" showed up on my GitHub pull request. What is it actually checking? My tests already pass.**

It reports approval status, which is separate from your tests. Claude Approvals adds a check with that name to each pull request it evaluates, and the check tells you who still has to approve the pull request. Those requirements come from a policy file in your repository, `.claude/approvals.yml`. Whether the check can stop you depends on the branch: where a branch requires the Claude Approvals check, GitHub can block the merge until it passes. To see where you stand, read the text beside the check's name, which gives a status such as **Waiting on human review from any person (1/2)**.